**Primary and secondary release manager duties in MCP**

The primary release manager in the Model Context Protocol (MCP) project coordinates six things: the release calendar, review scheduling for SEPs (Specification Enhancement Proposals), soft and hard freezes, SDK readiness, release publication and release communications. The secondary release manager has a supporting job. This person helps maintain the SEP review queue and the handoff notes, and at the same time prepares to lead the next release cycle.